After the Claude Messages API compacts a conversation, the summary has to carry the task forward into a later context window in place of the older history. One built-in prompt handles this by asking for state, next steps and learnings. The built-in text differs from model to model, but all versions request what is needed to continue, wrapped in `<summary></summary>` tags. These are the default summarization prompts of threshold compaction, the beta feature enabled with a `compact_20260112` edit.